**Joining a Zoom meeting from React without hooks**

Joining a Zoom meeting from React can be done imperatively, in a fixed sequence. Outside the component, `ZoomMtg.preLoadWasm()` and `ZoomMtg.prepareWebSDK()` run at module level. A POST carrying `meetingNumber` and `role` obtains a signature from an auth endpoint. The `zmmtg-root` element's display becomes block, `ZoomMtg.init` runs with `leaveUrl`, `patchJsMedia: true` and `leaveOnPageUnload: true`, and its `success` callback calls `ZoomMtg.join`. The partner-built Zoom plugin's zoom-meeting-sdk-web skill identifies this hook-free pattern as that of Zoom's official sample, zoom/meetingsdk-react-sample.

```tsx
import { ZoomMtg } from '@zoom/meetingsdk';

// Preload at module level (outside component)
ZoomMtg.preLoadWasm();
ZoomMtg.prepareWebSDK();

const getSignature = async () => {
  const response = await fetch(authEndpoint, {
    method: 'POST',
    headers: { 'Content-Type': 'application/json' },
    body: JSON.stringify({
      meetingNumber,
      role,
    }),
  });
  const data = await response.json();
  startMeeting(data.signature); // shows zmmtg-root, runs init, then join
};
```